**Separating the stable text from the changing question**

Fifty pages of lease terms stay the same from call to call, while the reader asks about rent, then renewal, then repairs. In a Claude Messages API request, the stable part belongs in the prefix and the question after it:

```json
{
  "model": "claude-opus-5-6",
  "max_tokens": 1024,
  "system": [
    { "type": "text", "text": "You answer questions about lease agreements." },
    {
      "type": "text",
      "text": "[full text of the 50-page lease]",
      "cache_control": { "type": "ephemeral" }
    }
  ],
  "messages": [{ "role": "user", "content": "How does renewal work?" }]
}
```

Prompt caching stores everything through the document block, because that block holds the `cache_control` breakpoint, and leaves the user message uncached.